**We already have a workspace that was made outside Terraform. How do I bring it under the Anthropic Terraform provider, and what can I read from it afterwards?**

Import it with its workspace ID:

```shell
terraform import anthropic_workspace.example_workspace '<workspace_id>'
```

Here `example_workspace` is the name given to the `anthropic_workspace` resource in your configuration, so substitute your own.

The resource exposes four read-only attributes. `id` is the ID of the Workspace. `created_at` is an RFC 3339 datetime string for when it was created. `archived_at` is an RFC 3339 datetime string for when it was archived, or `null` if the Workspace is not archived. `compartment_id` identifies the Workspace's encryption compartment.